A wholesale florist's ordering agent sat stuck for a whole weekend before Mother's Day. The developer had wired up notifications, yet none arrived that time, and he had no second way of noticing.

Monitoring Claude Managed Agents (beta) takes two layers. The first is webhooks: subscribe to the ones that signal a session needs attention, such as `session.status_idled`, `session.budget_reached`, and `session.status_terminated`, and verify the signature on every delivery.

The second layer exists because a webhook delivery can be missed. Run a scheduled job that lists your sessions and checks the idle ones. Had the florist's developer done this, the scheduled check would have turned up the idle session without any notification.

If a session uses async tools, idle sessions are not the whole picture. A call can be waiting for your answer while the session is still `running`, so the scheduled check should include those sessions too.